**Get Google-Managed Project Data Controls**

Get Google-Managed Project Data Controls is a beta endpoint of the Claude API:

```
GET /v1/organizations/providers/google/projects/{project_number}/data_controls
```

It returns the encryption keys and the storage buckets that a Google Cloud project has for Claude on Google Cloud's Agent Platform. The response also gives each region's status, so the keys and buckets come back together with the state of every region.